An approved vendor-link application, filed in Anthropic's Verification Portal by a company that uses Claude in a software vendor's product, can bring two benefits to internal-use requests through that vendor. Enterprise Frontier Safeguards (EFS, beta) applies if the vendor supports EFS. The data retention exemption, which runs Covered Models (those that require data retention) under the vendor's Legacy zero data retention (Legacy ZDR), applies only if the vendor has Legacy ZDR and has completed its own steps with Anthropic. Cyber Verification Program requests fall outside the exemption.